**What to gather before pointing Anthropic at EFS storage**

Have Terraform's output open, because it supplies each region's bucket name and project number. Look up a separate value as well: the number of the project that calls Claude, which can be a different project from the one holding the buckets. If you created your own key, collect its ID for every region; otherwise skip the customer-managed encryption key (CMEK) settings altogether. These values are the input to the data controls API, which configures Enterprise Frontier Safeguards (EFS, beta) storage for Claude models on Google Cloud.